**How to log a comment decision with `/regulatory-legal:comments`**

These steps apply to the `comments` skill of the regulatory-legal plugin in Anthropic's claude-for-legal repository. The skill tracks comment windows on NPRMs (notices of proposed rulemaking).

1. **Context is loaded.** Tracked NPRMs and their status come from `~/.claude/plugins/config/claude-for-legal/regulatory-legal/comment-tracker.yaml`. The default comment decision owner comes from `CLAUDE.md` in that same directory. The skill also tells Claude to load the gap-surfacer reference skill before substantive work, because gap-surfacer holds the comment-tracker.yaml schema, the per-send Slack confirmation rule and the `comment-decision` `gap_type` semantics.

2. **Enter the decision.** Pass the item's ID to `--decide`, choose one of three outcomes and give a brief rationale:

```
/regulatory-legal:comments --decide CMT-001
Decision: [filing / not-filing / waived]
Rationale: "[brief — e.g., 'Rule doesn't apply to our model' or 'Filing comment on Section 3']"
```

3. **Clear the gate if the decision is "filing".** Before logging that outcome, Claude is told to read `## Who's using this` in the plugin's CLAUDE.md. If the role there is Non-lawyer, Claude asks whether an attorney has reviewed the matter and does not log the decision without an explicit yes. The same check always precedes producing a comment letter or regulator-response draft for submission. Not-filing and waived decisions skip the gate, as do tracking views and deadline reminders.

4. **Set the filing reminder.** Logging updates the tracker. When the decision is "filing", the skill prompts for a filing deadline reminder, calculated as the comment deadline minus 5 business days so that there is time for internal review.